The `status` field returned by the tool `get_info_from_identifiers` tells the funding-digest skill (S&P Global plugin, anthropics/financial-services) how to treat a company. `"Operating"` means the company is safe to query for funding rounds. `"Operating Subsidiary"` means it is owned by a parent and will return zero funding rounds, so it is not queried and is only noted in the digest as context, for example "acquired by [Parent]". Any other status, such as closed or inactive, means the company no longer operates: historical data may exist, but there is no new activity.